**Before writing a retry loop around Claude API calls in Java**

Hand-written retry code may duplicate what the Anthropic Java SDK already does. For errors it considers retryable, including connection errors and 5xx server errors, the SDK tries the request again up to twice, for a total of three attempts. An application that wants a different number can set it when constructing the client, through the builder method `maxRetries`.

```java
AnthropicClient client = AnthropicOkHttpClient.builder()
    .fromEnv()
    .maxRetries(4)
    .build();
```